**Where does the OAuth token go when Claude calls a remote MCP server? I assumed it belonged in the `mcp_toolset` entry in `tools`.**

It belongs on the server definition. With the MCP connector (a beta feature that lets the Messages API reach remote Model Context Protocol servers without your own client), each entry in `mcp_servers` can carry an `authorization_token` field. Put the access token there:

```json
{
  "mcp_servers": [
    {
      "type": "url",
      "url": "https://example-server.modelcontextprotocol.io/sse",
      "name": "authenticated-server",
      "authorization_token": "YOUR_ACCESS_TOKEN_HERE"
    }
  ]
}
```

The matching `mcp_toolset` refers to this server by name through `mcp_server_name`. You complete the OAuth flow before calling the API and refresh the token as needed. For a detailed explanation of that flow, read the Authorization part of the MCP specification at https://modelcontextprotocol.io/specification/2025-11-25/basic/authorization.